One capital letter can be the difference between a full report and an empty one. Say that projects carry the tag value `RND-01` and a script sends `rnd-01` in its filter: the beta Usage and Cost Analytics API on Claude Platform doesn't treat the two as equal, and the request can come back with no rows. The rule behind this is that project tag values are case-sensitive.